Pulpit AI is a tool that turns sermons into content. Pastors upload a sermon and quickly receive 20+ pieces of content drawn from it. The product is meant to help pastors and church teams communicate with and reach both their congregation and their local community. Anthropic's customer case study on Pulpit AI describes it as a small company located in North America that builds on the Claude Platform.